**Listing quotes and document titles under a cited answer**

Markers like `[1]` help only when the reader can see what they point to. For answers generated with the Claude API citations feature, a list beneath the text can pair every number with the quoted passage and the title of the document that it came from. The Claude Cookbook's PetWorld example prints a line such as:

```
[1] "Once your order ships, you'll receive an email with a tracking number." found in "Order Tracking Information"
```

The quote comes from the citation's `cited_text` field and the title from `document_title`, and duplicates appear once. The Python function that appends this list is `visualize_citations`.